**Q: What does "working agentically" mean, and how is it different from chatting with Claude?**

A: Claude Academy's AI Fluency for Scientists (beta) draws the line at who directs the steps. In a chat, you direct every one of them, so the AI saves you time only while you are there. Working agentically means handing over a whole workflow and knowing how to tell whether you can trust the result. The course section "Learn to work agentically" teaches both parts. You finish it with a tested skill that does part of your work the way you would, and an agent that reports on your field every week.